**`models[]` filter in the Messages Usage API**

`models[]` is an array query parameter of the Messages Usage API, the `usage_report/messages` endpoint of Anthropic's Admin API under `https://api.anthropic.com/v1/organizations`. It restricts the token usage report to the models listed in it. Requests to this endpoint authenticate with an Admin API key, which begins with `sk-ant-admin`. The Python parameters below, passed to `requests.get`, keep only usage from `claude-sonnet-5-5`:

```python
from datetime import datetime, time, timedelta

end_time = datetime.combine(datetime.utcnow(), time.min)
params = {
    "starting_at": (end_time - timedelta(days=7)).strftime("%Y-%m-%dT%H:%M:%SZ"),
    "ending_at": end_time.strftime("%Y-%m-%dT%H:%M:%SZ"),
    "models[]": ["claude-sonnet-5-5"],
    "bucket_width": "1d",
}
```